**When a never-trusted folder accepted local MCP approvals**

Older Claude Code releases let an untracked `.claude/settings.local.json` approve a project's MCP (Model Context Protocol) servers without the user ever having accepted the workspace trust dialog for that folder. Newer releases hold those approvals until the folder is trusted, except in the user's own configuration home (the home directory, or a directory whose `.claude` is `CLAUDE_CONFIG_DIR`). The looser handling belonged to versions before v2.1.207.